Getting Claude to follow brand or legal process guidelines, to draft blog posts, or to create PDF files calls for instructions about how a task is done. In the Claude apps, all of these are example uses of a Skill, a folder of instructions, scripts and resources that teaches Claude to complete a task in a repeatable way. By contrast, a customer hub or a research buddy is an example of a Claude project, which stores knowledge.